Claude Tag read-only mode, which makes claude.ai and Slack refuse certain manual changes, leaves two kinds of setting editable. One is `reply_mode`, the reply mode. The other is any Claude Tag setting that the Claude Tag API (beta, Claude Enterprise organizations only) doesn't manage. A setting of that second kind can be changed by an organization owner and by other people who can save it on a channel.